**Confirming a Bundle change after a failed request**

To find out whether a change to a Claude Tag Bundle took effect, read the Bundle itself when the feed cannot be trusted: its repository lists, plugin list, credential list or domain entries. The Activity Feed may show credential or domain entry events for something never stored, may lack an event for a plugin request, or may hold a repository event listing no changes. All three can follow a `503` response from the Claude Tag API, a beta for Claude Enterprise organizations.